**Q: So the Claude Tag API just told me a domain already exists. Does the error say which one it means? And what other domain errors might I run into?**

It does say which one. In the beta Claude Tag API, the `BetaDomainAlreadyExistsErrorDetails` object carries the `error_code` value `domain_already_exists` and also a `domain_id` string. That string is the Bundle Domain's identifier, and it starts with `apr_`. There are three domain error codes in all. The other two are `domain_limit_exceeded`, found in `BetaDomainLimitExceededErrorDetails`, and `domain_read_only`, found in `BetaDomainReadOnlyErrorDetails`. Those two objects list only the `error_code` field, so `domain_id` comes with the already-exists error alone.